Logs at a small wedding-planning app are wiped after three days to keep storage tidy. Then a planner mentions that vendor-email drafts from Claude looked wrong about two weeks ago, and there is nothing left to inspect. The developer also can't tell whether usage climbs on weekends.

For Claude Platform on AWS, the Claude API run by Anthropic and accessed through an AWS account, Anthropic recommends logging activity on at least a 30-day rolling basis. The purpose is to understand usage patterns and to investigate issues, which are this app's two gaps.

The fix is to extend retention to 30 days or more. Useful fields to store include the response headers `x-amzn-requestid` (the AWS request ID) and `request-id` (the Anthropic request ID). If AWS CloudTrail is to record inference calls, data event logging must be configured explicitly, and it adds CloudTrail charges.